**Q: I want to remove a plugin marketplace from Claude Code. I'm fairly sure that wipes what its plugins have stored, not just the listing. Do I have that right?**

You do. Removing a marketplace deletes its plugins' settings and saved data. Claude Code 2.1.327 improved the `/plugin` command so that the question it asks before removing a marketplace now states this deletion. Read that question before you answer, and keep the marketplace if you still need the settings or data of any of its plugins. The same release fixed a display problem in `/plugin` too: a marketplace's page no longer shows another marketplace's error.